**`disableAutoUpdates` and damaged files in the Linux offline package**

`disableAutoUpdates` affects how Claude Desktop on third-party (3P) reacts to a damaged file in its offline Linux package. When the setting is absent, the app's first move is to download a replacement from `downloads.claude.ai`. On a network that blocks this host, a download error appears rather than a message about damaged files. The repair doesn't change: reinstall the package from the `.deb` of the installed version, or from your own apt repository if the device gets it there, then restart the app.

```bash
sudo apt install --reinstall ./claude-desktop-offline.deb
```